**Did the app answer badly, or did the call never succeed?**

A score of zero suggests that the Claude app produced a poor response. If the Claude API request itself failed, that reading is wrong, so writing `grade: 0` for the case is a runner bug. Forcing an API failure ahead of the paid eval run shows which behavior the runner has. The correct record for such a case is `status: error`.